**Can a `running` result and the final result for the same call both sit in one `user` message, or should one win?**

In Anthropic's Python loop for async tools on the Claude Messages API, the newer one wins. When no response from Claude has been stored since the last results, the loop rebuilds that last `user` message instead of adding another, keyed by `tool_use_id`:

```python
last_results = {}  # cleared whenever an assistant message is stored

def add_results(results):
    if last_results:
        messages.pop()
    for result in results:
        last_results[result["tool_use_id"]] = result
    messages.append({"role": "user", "content": list(last_results.values())})
```

Replacement is correct when a final result follows a call's first `status: "running"` result, the only case that program has. If you send progress updates, you need different rules: an update and a first running result share the same `status`, so your code must tell them apart.